The proven-domain check in the Claude Console runs at different times depending on a Linked billing app's status (Claude Platform OAuth, beta). For an app in testing, it happens only when you publish. With the status **In review**, an edit is accepted only if the homepage and every redirect URI that isn't local are already on domains your organization has proven. An edit that fails is refused, and the Console doesn't offer a way to prove the domain then. Wait for the review to end before moving to an unproven domain.